# Error Catalog for a Transparency Log Verifier

Distinct error names make a verification report readable. The names below are suggestions for your own code, not API values; the conditions come from the leaf rules of Anthropic's Access Transparency transparency log (beta). A leaf entry is a version byte followed by canonical JSON describing one event.

### `UNKNOWN_VERSION`
Raised while parsing raw entries, such as those in an entry bundle, when the first byte is a version you do not recognize. Reject the entry.

### `UNEXPECTED_TYPE`
Also raised on raw entries. Only `anthropic_access` and `cmek_preserve` are acceptable values of `type`.

### `BAD_OPTIONAL_VALUE`
Raised on an Activity Feed event whose optional field, such as `user_profile_id`, is neither a string, `null`, nor missing. Reject the event. The remaining cases are not errors: any string, `""` included, is copied into the leaf, and a missing or `null` value leaves the key out entirely.

### `PROOF_MISMATCH`
Raised when no rebuilt leaf hash matches the inclusion proof. Two causes need telling apart.

*Your own rendering.* Strings such as `reason_code`, `created_at`, and `accessed_at` must equal the served bytes. Timestamps are RFC 3339 UTC ending in `Z`. For `created_at`, the fraction is exactly six digits, or absent when microseconds are zero. For `accessed_at`, it is the shortest of zero, three, six, or nine digits that loses no nanoseconds. A single formatter shared by both fields will therefore get some values wrong.

*A changed event.* If an optional field was removed, added, or altered in what you were served, verification fails regardless of which leaf the log holds, provided your verifier rebuilds a leaf version that includes that field.